**Q: If my prompt says "always use the tool", can I skip checking whether Claude Sonnet 5.6 really did?**

Keep the check. Claude Sonnet 5.6, like Claude Opus 5.6, rejects forced tool calls: `tool_choice` types `any` and `tool` return a 400 error. The approach on these models is to leave `tool_choice` at its default, `auto`, and say in the prompt when to use the tool. That instruction isn't a guarantee, and the model might still answer without calling anything. Look for a `tool_use` block, the content block that represents a call. With the Python SDK, where `client` is `anthropic.Anthropic()` and `weather_tool` is your `get_weather` definition:

```python
response = client.messages.create(
    model="claude-sonnet-5-6",
    max_tokens=1024,
    tools=[weather_tool],
    messages=[{"role": "user", "content": "Use get_weather to check Paris."}],
)
calls = [block for block in response.content if block.type == "tool_use"]
if not calls:
    print("No tool call in this response")
```